**Iterative improvement with skill-creator**

The skill-creator skill, a helper for building and refining Claude skills, also supports iterative improvement. Anthropic's Complete Guide to Building Skills for Claude recommends that authors who have used their skill and met edge cases or failures bring those examples back to skill-creator. The guide's example prompt for doing so is:

```
Use the issues & solution identified in this chat to improve how the skill handles [specific edge case]
```